**Multi-turn conversations in TypeScript without a client object**

A developer who knows the Python Claude Agent SDK may look for a TypeScript counterpart to `ClaudeSDKClient`, the Python class that holds a session across queries. The TypeScript Agent SDK offers no such object. To keep several prompts in one conversation, make a separate `query()` call for each prompt and let the SDK find the newest session in the current directory. No ID needs to be stored. Every call after the first asks for this behavior by including `continue: true` in its `options`.

```typescript
options: {
  continue: true,
  allowedTools: ["Read", "Edit", "Write", "Glob", "Grep"]
}
```